When a Swift app wants a typed value back, such as a trip with a destination and a number of days, it can ask Claude to return an instance of its own struct. The model must list structured output among its capabilities, a condition that every model constant compiled into Claude for Foundation Models meets. In that package (beta, for the OS 27 betas), the request passes the type as `generating:`, and the type carries the `@Generable` annotation with `@Guide(description:)` on its properties. `auth` stands for the credential:

```swift
@Generable
struct Trip {
  @Guide(description: "Destination city") var destination: String
  @Guide(description: "Length in days") var days: Int
}

let session = LanguageModelSession(model: ClaudeLanguageModel(name: .opus5_5, auth: auth))
let response = try await session.respond(to: "Plan a trip to Tokyo.", generating: Trip.self)
print(response.content.days)
```